Scholar Sidekick MCP, a citation plugin in the Claude marketplace, provides six tools. `resolveIdentifier` turns scholarly identifiers into structured bibliographic metadata, `formatCitation` renders citations in a chosen style, and `exportCitation` exports references to formats such as BibTeX. The remaining three are checks: `checkRetraction` for retractions and related notices, `checkOpenAccess` for open-access status, and `verifyCitation` for comparing a cited title with the record found at the cited identifier.